**I figured the Loopio plugin could only search our content Library, read-only. Can Claude change anything in there?**

The plugin is not limited to searching. The Loopio plugin for Claude lists three tools for the Loopio content Library:

- `search_library_entries`
- `create_library_entry`
- `update_library_entry`

So besides the search tool, there is one for adding a new Library entry and one for updating an existing entry. This fits how Loopio's Claude Marketplace listing describes the plugin, as a way to securely access and manage your content Library. Loopio is an AI-powered RFP and proposal response platform, and you need an active Loopio subscription for the plugin to work.